A case brief helps a student remember a case and cannot replace reading it, so a student who can't give the holding in one sentence should reread the case first. That check comes before anything else when `/law-student:case-brief`, from the law-student plugin in anthropics/claude-for-legal, runs in drill-me mode. Once the holding is stated, the student is asked for the facts, the issue, the reasoning and the rule one after another, and weak or incorrect answers are challenged.